**Hosting Claude Code cloud sessions on your own infrastructure**

An organization that wants Claude Code cloud sessions to run on its own machines or containers registers them with a self-hosted environment through a runner process. On v2.1.224 or later, `claude self-hosted-runner` starts that process. An operator who wants guidance can run `claude self-hosted-runner setup` for a walkthrough. Spawning runners on demand is handled by `claude self-hosted-runner orchestrator`, and a runner that is already deployed can be diagnosed with `claude self-hosted-runner doctor`.